**Claude Agent SDK cookbook: tools to install first**

The Claude Agent SDK recipes in Anthropic's claude-cookbooks repository begin their setup with three installs for anyone who lacks them: uv, Node and the Claude Code CLI (command-line interface). The commands for uv and the CLI are:

```
curl -LsSf https://astral.sh/uv/install.sh | sh
npm install -g @anthropic-ai/claude-code
```

The `npm` step is optional, since the `claude-agent-sdk` package bundles the CLI. The exception is a notebook that lists the separate CLI install among its own prerequisites.